**The data retention 400 error for Covered Models**

On the Claude API, this 400 `invalid_request_error` means the data retention configuration doesn't meet the requirement of the requested Covered Model:

```json
{
  "type": "error",
  "error": {
    "type": "invalid_request_error",
    "message": "In order to access this model, your organization or workspace must have data retention enabled."
  }
}
```

Covered Models require 30-day retention unless the organization qualifies to use them with zero data retention. The 400 applies to Claude Fable 5.2, 5.1 and 5 and Claude Opus 5.6. Claude Mythos models return a 404 `not_found_error` instead.